During the year-end code freeze, a payroll software team wants Claude to keep looking at the tax-tables repository but stop changing it. A developer puts that repository on the view-only list and submits nothing else. The request comes back refused:

```text
read_only_repositories: the bundle grants write access to what an entry names; send `repositories` too; `details.repositories` lists each one
```

This is `repository_writable`, a status `400` error from the Claude Tag API (in beta, for Claude Enterprise organizations only). The Bundle, which holds Claude's repository access, currently grants write access to the repository that the added entry names, and the update included only `read_only_repositories`.

Making the repository read-only takes an update that includes `repositories`, the write access list, together with `read_only_repositories`. For any repository that should remain writable, the developer drops its entry instead; `error.details.repositories` lists every affected one.